An essay-feedback tool is evaluated with a rubric inherited from classroom grading, where marks run out of 100. Its developer wonders how the eval report can tell that a 72 is a middling mark.

It has to be told. In the hillclimb eval report's `state.json` (schema `hillclimb/v2`), `scale` on a `Metric` is the upper bound of the raw score range. When the field is missing, a binary metric gets 1, and a float or judge metric gets 10. Any other range, such as 5 or 100, should be stated explicitly.

```json
"metrics": [
  { "id": "rubric_mark", "kind": "judge", "scale": 100 },
  { "id": "on_topic", "kind": "binary" }
]
```

Here `rubric_mark` needs the explicit 100, while `on_topic` is correct with the binary default of 1.